**Wording that fixes the layout of a sublease summary**

*My parser needs predictable sections from Claude. Is there a known phrasing that works?*

Anthropic's legal summarization guide pairs a formatting instruction with a short sample in its sublease prompt for Claude Opus 5.6:

```text
Provide the summary in bullet points nested within the XML header for each section. For example:

<parties involved>
- Sublessor: [Name]
// Add more details as needed
</parties involved>
```

The sentence asks for bullets wrapped in an XML header, meaning an opening and closing tag named for the topic. The `<parties involved>` block demonstrates the shape. Since every part of the summary comes back inside tags, your code can pull each one out as a post-processing step, and summaries of different agreements follow one pattern.